`entry.custom_id` ties a Message Batch result back to the request that produced it in the Claude API Ruby SDK. It returns the `custom_id` that was set on the request when the batch was created. Results come back in any order, so this value, and not an array index, is the key to use when storing them.

```ruby
by_id = {}
client.messages.batches.results_streaming(batch.id).each do |entry|
  by_id[entry.custom_id] = entry.result
end
by_id["request-1"]
```